Unset workspace limits on Claude Platform match the organization's limits. Workspace limits are the custom spend limit and rate limits that can be assigned to a single workspace. Leaving them unconfigured does not make a workspace unlimited: it gets the same limits as the organization that contains it. Setting a custom value is the way to hold that workspace to something lower.